Target IDs in the Claude Tag API are opaque values that identify Bundle targets, the records of a Bundle attached to a Slack channel or workspace. A target ID is never the channel's or workspace's own ID. It also isn't sufficient alone: the target doesn't hold its Bundle's ID, and requests for the target need both IDs. The API is in beta, for Claude Enterprise organizations only.